`xhigh` effort with adaptive thinking helps when Claude Sonnet 5.5 is asked for JSON in the prompt instead of through structured outputs. On tasks needing a few steps of working out, the model does that work in its thinking and nearly always returns only the JSON. Output tokens total roughly what they do at `high`, since the working shifts out of the response text and into the thinking.